**`output_config.effort` rejected behind an LLM gateway**

`output_config.effort` carries the effort setting in Claude Code requests. When the upstream provider rejects it or its `anthropic-beta` value, Claude Code resends the request once without them and omits them from later requests. The gateway needs no change if it forwards the `400` unmodified and the message does one of these:

* Names `output_config.effort` alongside `Extra inputs are not permitted`
* Says the model doesn't support the effort parameter
* Starts with `Unexpected value(s)` and lists `effort-2025-11-24` for the `anthropic-beta` header (v2.1.310 or later)

A value set through `ANTHROPIC_BETAS` keeps being sent and must be removed by the developer.